# Questions and answers: the EBADF resume error in Claude Code on Windows

**What does the message look like?**
It begins `Windows reported an error (EBADF) when Claude Code read this session's transcript file, although the file had opened normally.` The command's own failure line, such as `Failed to resume session <session-id>`, comes before it.

**What went wrong?**
The resumed session's transcript file opened, and the read that followed failed with the system error EBADF. That error gives no reason, so Claude Code suggests a likely one: other software intercepting file reads, for example security, encryption or endpoint-management tools.

**Does Claude Code exit?**
That depends on how you resumed. After `/resume` inside a session, the current session carries on. A `claude --resume` or `claude -p` command ends with exit code 1.

**Which folder should be excluded from that software?**
Exclude the one holding session transcripts. By default they live under:

```text
%USERPROFILE%\.claude\projects
```

If `CLAUDE_CONFIG_DIR` is set, they live under the directory it names. Resume the session again once the exclusion is in place.

**What if an exclusion isn't possible?**
Add Claude Code to that software's allowed applications, then resume.

**Why is there no explanation on my version?**
Releases before v2.1.282 did not include one. On those, `claude --resume <session-id>` stopped at `Failed to resume session <session-id>`, and a `-p` run showed just the system error text, such as `Failed to resume session: EBADF: bad file descriptor, read`.